**When the Claude Code CLI explains its own failure**

Some Claude Code exits come with an explanation, because the CLI reports an error result before the process ends. The Claude Agent SDK, in Python and in TypeScript, then swaps out its ordinary process-exit error for one that includes the CLI's report. That report is the best first clue, ahead of the exit itself, and it follows the colon in a message of the form `Claude Code returned an error result: <the CLI's own error report>`.